**Q: plugin-settings skill in plugin-dev: just the file format, right? Nothing on reading it from scripts?**

It goes further than the format. In Anthropic's plugin-dev toolkit for Claude Code plugins, the plugin-settings skill describes the `.claude/plugin-name.local.md` configuration file and also teaches how to parse it in bash scripts, using sed, awk and grep patterns. It covers temporarily active hooks, built with flag files and quick-exit. Atomic file updates and validation are included, along with gitignore and lifecycle management for the settings file. For real-world examples, the skill draws on two plugins: multi-agent-swarm and ralph-loop.